**Signature check for Go: what two values come out of a tool handler, and which field turns on caching?**

A handler given to `toolrunner.NewBetaToolFromJSONSchema` (after the name and description) returns an `anthropic.BetaToolResultBlockParamContentUnion` and an `error`. For prompt caching in the beta tool runner of Anthropic's Go SDK, fill `OfText` with a text block and set its `CacheControl` field:

```go
searchDocuments, err := toolrunner.NewBetaToolFromJSONSchema(
	"search_documents",
	"Search documents for relevant information.",
	func(ctx context.Context, input SearchDocumentsInput) (anthropic.BetaToolResultBlockParamContentUnion, error) {
		return anthropic.BetaToolResultBlockParamContentUnion{
			OfText: &anthropic.BetaTextBlockParam{
				Text:         fmt.Sprintf("Found 3 documents matching: %s", input.Query),
				CacheControl: anthropic.NewBetaCacheControlEphemeralParam(),
			},
		}, nil
	},
)
```

`SearchDocumentsInput` is your own input type. The setting lands on the inner block that Claude receives, since the Go runner cannot currently set `cache_control` on the outer `tool_result` block.